Why is a Claude project a conversation? Classic projects, the earlier kind in claude.ai chat and Cowork, group conversations and reference files but have no threads. The newer Projects, a public beta for Pro, Max, Ultra, Team, and Enterprise plans, give you a single ongoing conversation from which Claude runs tasks as parallel threads. Anthropic laid out the reasoning for the conversational design in its launch announcement at https://claude.com/blog/projects-redesigned, titled "Projects redesigned: from folder to conversation".